Having just an agent ID such as `agent_abc123` is enough to reference the agent when you start a Claude Managed Agents session over raw HTTP (beta `managed-agents-2026-04-01`). The agent must already exist. In the body of `POST /v1/sessions`, the `agent` object carries `type` and `id`, and the `version` key may be left out.

```json
{
  "agent": { "type": "agent", "id": "agent_abc123" },
  "environment_id": "env_abc123",
  "async_tools": { "type": "enabled" }
}
```

To state a version, write `"agent": {"type": "agent", "id": "agent_abc123", "version": 1}`. The plain string form `"agent": "agent_abc123"` is accepted as well.